Seeing two storage dropdowns, an engineer at a solar-panel installer assumes they call for two separate buckets, one per kind of data, for the company's site-survey assistant.

One bucket fills both. A workspace with Enterprise Frontier Safeguards (EFS, in beta) on Claude Models on Google Cloud (Anthropic managed) takes the customer's bucket under **Sealed Safety Data storage** and that same bucket under **Safety Case and Transcript storage**. Leaving the second one empty makes the save fail. After a bucket is saved there, the setting can't be cleared for as long as the workspace is on EFS.

Two situations call for the Anthropic account team. If the Claude Console doesn't display **Safety Case and Transcript storage**, contact them before saving. If the Console refuses the bucket, contact them before connecting a different one.